**Q: Our MCP client identifies itself with a hosted metadata URL. Do we have to register again whenever the authorization server changes, as with dynamically registered IDs?**

You don't. In the Model Context Protocol (MCP) specification, revision `2026-07-28`, client IDs based on Client ID Metadata Documents are portable across authorization servers. Such a client ID is a self-hosted HTTPS URL, for example `https://app.example.com/oauth/client-metadata.json`, and the authorization server resolves it on demand. No re-registration is needed when the authorization server changes.

Pre-registered credentials and persisted Dynamic Client Registration credentials behave differently, since they are bound to the issuing server and require re-registration. Your client SHOULD still check an authorization server's metadata for `client_id_metadata_document_supported`, the property through which the server advertises support for these documents.